After adding the prompt caching marker `cache_control` to a Claude Messages API request, a developer will want to confirm that the cache is being hit. The evidence is in the response, within the same `usage` object that reports `input_tokens` and `output_tokens`. Two fields there are the ones to inspect for caching: `usage.cache_creation_input_tokens` and `usage.cache_read_input_tokens`.